**Seeing which agent configuration a Managed Agents session uses**

Passing a bare agent ID to `POST /v1/sessions` in Claude Managed Agents (beta) pins the latest version of that agent for the session. The response reveals what was pinned. It includes the agent's `version`, `model`, `system` prompt, `tools`, `skills` and `mcp_servers`, along with its `id`, `name`, `description`, `execution_identity` and `multiagent` values. All of these appear in the session object's `agent` field. In Anthropic's example, that field shows an agent named `My First Agent` at version `1` with the model `claude-opus-5-5`.